# Glossary: Claude Developer API key terms

**Developer API key.** A secret that lets code call Claude through the Claude API. It is created in the Claude Console.

**Admin API key.** The other kind of API key on Claude Platform, which is for managing an organization. An application that needs to call Claude uses a Developer API key instead.

**Create key dialog.** The Claude Console form where a Developer API key gets its name and three settings: **Expires**, **Linked account** and **Scope**.

**Expires.** The setting for how long a Developer API key lasts. It is fixed at creation and can't be edited afterward.

**Scope.** The setting for the workspace in which a Developer API key works.

**Linked account.** The setting for who a Developer API key acts as. Its three choices produce the three key types defined next.

**Personal key.** A Developer API key linked to the person creating it. In the **Linked account** list, that person picks their own name, which carries the label **(you)**, and the key acts as them.

**Service account key.** A Developer API key whose **Linked account** is a service account. The option is restricted: nobody but an organization admin can pick a service account while creating a key.

**Legacy workspace key.** The result of setting **Linked account** to **Not linked**. New integrations shouldn't use this type, which leaves a personal key or a service account key as the alternatives.